**Missing email or groups in Okta org server tokens**

The Okta org server can issue id_tokens that carry neither the user's email nor their groups. A Claude apps gateway that uses that server as its OIDC issuer therefore has to get those values another way, and it can read them from the `/userinfo` endpoint. For this issuer, enabling the lookup is required rather than optional. It is turned on in the `oidc` section of `gateway.yaml` by setting `userinfo_fallback` to `true`:

```yaml
oidc:
  issuer: https://example.okta.com
  userinfo_fallback: true
```